A lookup keyed on `"refund"` misses when the incoming value is `"refund\n"`. Tool handlers moving from Claude Haiku 3.5 or Claude Haiku 3 to Claude Haiku 5.5 can meet this situation, so exact-match logic has to tolerate the extra character. This Python snippet shows one approach:

```python
actions = {"refund": 1, "exchange": 2}
param = "refund\n"
actions.get(param)               # None
actions.get(param.rstrip("\n"))  # 1
```

The cause is trailing newline preservation: Claude 4.5 and later models leave those newlines in tool call string parameters.